Exactly one server tool can remain in a Claude API request that is submitted for a token count, and the resulting figure is partial. It accounts for the executor's first sampling call only, so it should be read with that limit in mind. The tool in question is the advisor tool. With any other server tool in the request, `messages/count_tokens` returns an error in place of a count.